**Q: We saved a Google Cloud service account key and an OAuth sign-in in our organization's settings for Claude Tag. What does the self-hosted Agent Proxy actually receive?**

The proxy gets tokens in both cases. For a Google Cloud service account key, or a private key, the key stays with Anthropic. The proxy receives only a token made from that key, and the provider decides how long the token lasts.

For a service that your organization signed in to with OAuth as a bundle credential, the proxy receives that service's access token.

Static secrets are handled differently. A bearer token, password or AWS secret access key saved in those settings goes to the proxy when a request needs it.